**Sandbox keys that block `/sandbox` in Claude Code**

Setting certain keys through managed settings or the `--settings` flag prevents Claude Code's `/sandbox` command from changing the Bash sandboxing configuration, which confines the file writes and network hosts of Claude's shell commands. Three keys have this effect: `sandbox.allowUnsandboxedCommands`, `sandbox.autoAllowBashIfSandboxed`, and `sandbox.enabled`. For example, someone who starts Claude Code with `sandbox.enabled` passed in `--settings` and then tries to make a change in `/sandbox` sees the command stop with `Sandbox settings can't be changed here`.